A lab manager's basic Zoom bot already replies to her research group. Now the group wants it to answer free-form questions, send a reminder every morning, remember earlier exchanges and walk people through longer requests.

Each wish lines up with one of four advanced integration examples indexed by the Zoom Team Chat skill (`build-zoom-team-chat-app`), part of the partner-built Zoom plugin in anthropics/knowledge-work-plugins:

- For free-form questions, LLM integration covers integrating Claude/GPT (`examples/llm-integration.md`). LLM stands for large language model.
- For the morning reminder, scheduled alerts combine cron with incoming webhooks (`examples/scheduled-alerts.md`).
- For memory, database integration stores conversation state (`examples/database-integration.md`).
- For longer requests, multi-step workflows handle complex user interactions (`examples/multi-step-workflows.md`).

The skill lists these apart from its authentication, basic operations and interactive feature examples, so she can go straight to the file that matches each request.